An engineer building a meeting note-taker in Node.js has his app credentials and the values from Zoom's webhook, but he isn't sure how to combine them into the proof that the streaming server expects when he connects.

The RTMS guide in the partner-built Zoom plugin (anthropics/knowledge-work-plugins) spells out the recipe for the Zoom RTMS handshake signature. Three values are joined with commas in a fixed order: the client ID, the meeting or session ID, and the stream ID. That message is hashed with HMAC-SHA256, keyed with the client secret, and the digest is encoded as hex:

```javascript
const idValue = payload.meeting_uuid || payload.session_id;
const message = `${clientId},${idValue},${streamId}`;
const signature = crypto.createHmac('sha256', clientSecret)
  .update(message)
  .digest('hex');
```

The template has no spaces after its commas. He needs this signature for both RTMS WebSocket handshakes, the signaling one and the media one.